**Where admins switch on automatic permissions for the desktop app**

An admin who wants Claude Code on the Claude desktop app to make permission decisions for users has to turn the capability on, because it starts out disabled there. The toggle is found under Organization Settings -> Claude Code. Anthropic gave this instruction to admins on March 24, 2026, and the feature it controls is auto mode.